**Where charges for Claude Code and Claude Desktop appear on Google Cloud**

Messages sent from Claude Code or Claude Desktop are charged by Google Cloud when the apps are connected to the Google managed Claude service. A team that points either app at its Google Cloud project should expect that activity to be billed along with the project's other Claude calls on the service. Google Cloud bills all of it as Agent Platform usage, after the platform (formerly Vertex AI) where Google runs the models.